**Windows: the Claude Code background service exits with code 1 on every start**

If Claude Code on Windows reports `background service exited before it became reachable` at each attempt, with exit code 1 and `nothing on stderr`, every new background service is assuming a different service already owns the lock and quitting. That happens because the lock points to a process Claude Code cannot signal and cannot prove has ended. The background service hosts background sessions, so none can open. Remove the lock file and then reopen the session or dispatch again. The file to delete is `~/.claude/daemon.lock`.